`event_delta` events carry incremental response text on a Claude Managed Agents (beta) stream, and their delivery is best effort. When the server is under load, it might shed the deltas for an event. The client then holds a contiguous prefix of the text and gets no more deltas for that event. Shedding does not affect the buffered `agent.message`, the event emitted after the model request completes, which arrives with the complete text. Text accumulated from deltas is for display only and must never be treated as the final response.